**Where `agent-memory-2026-07-22` and `2026-10-21` go**

The value `agent-memory-2026-07-22` is what Anthropic's example requests pass in the `anthropic-beta` header when they edit a memory store, a named container for agent memories on the Claude API. The same examples pass `2026-10-21` in `anthropic-version`. A third header, `anthropic-workspace-id`, is also accepted and appears in the Claude Platform on AWS example. All three are listed as optional for the beta endpoint Update a Memory Store (`POST /v1/memory_stores/{memory_store_id}`).